A general counsel is preparing for a meeting about a workplace complaint. The investigation is still open, the notes have piled up, and she wants to know which evidence on each issue holds up best.

The `investigation-query` skill handles this kind of question. It belongs to the Employment Counsel Plugin (employment-legal) in Anthropic's claude-for-legal GitHub repository, and it answers questions against an open investigation log, the running record of entries for a matter. It covers four things: what witnesses said, where accounts conflict, what gaps exist, and what the strongest evidence is on each issue.

She names the matter and asks her question:

```
/employment-legal:investigation-query [matter name]
What is the strongest evidence on each issue?
```

Like every output of the plugin, the answer is a draft for attorney review. She still reviews, verifies and decides.